To match flagged exchanges with its archive, a 3D-printing marketplace hashes the text it gets from Anthropic and compares it with a hash of what its support agent originally sent. The hashes disagree on exchanges that include photos of failed prints and long links.

A byte-for-byte match isn't to be expected. The Safety Cases API, in beta within the Compliance API, returns the flagged messages of a Safety Case (the record Anthropic sends for review), and the request and response in `details.content` aren't an exact copy. Anthropic removes thinking blocks, redacts MCP server tokens, and cuts some URLs down to their host. It can also replace an image or a document with resized images or a placeholder.

The developer drops the hash comparison and matches on the message ID, which the read returns in `details.message_id`, against IDs in the marketplace's own logs.